**Q: As the platform, can I end a customer's linked billing connection myself? I assume Anthropic lets them know either way.**

You can unlink them, but the notification depends on how you do it. Linked billing (beta) gives you two routes:

- **In the Claude Console:** an Admin in your organization unlinks the customer on the User profiles page. The customer gets no email, so tell them yourself.
- **From your back end:** Anthropic usually emails the customer.

A user profile is the record that you create for each customer organization that pays. Besides working with profiles in the Console, you can create, list, and update them with the User Profiles API.